Each property manager using a rental maintenance app has a personal login for a work-order service. The developer currently keeps a token table and sends the right token with every call.

Vaults in Claude Managed Agents (beta, header `managed-agents-2026-04-01`) replace that table. A vault is the collection of credentials for one end user, registered once and referenced by ID. It is attached when the session is created, through `vault_ids`, a list of vault IDs. In Python:

```python
session = client.beta.sessions.create(
    agent=agent.id,
    environment_id=environment.id,
    vault_ids=[vault.id],
    title="Priya's open work orders",
)
```

One agent definition can serve every manager, because the vault is chosen per session. Java spells the parameter `vaultIds`, PHP `vaultIDs`, C# `VaultIds` and Go `VaultIDs`. Vaults are workspace-scoped, so any API key with access to the workspace can reference them when creating a session.